**Built-in commands while viewing an in-process teammate in Claude Code**

Built-in commands go to the team lead's session even when you are viewing an in-process teammate, meaning one that runs inside your main terminal. Plain text and skills, by contrast, go to the teammate. Two safeguards apply. `/compact`, `/clear`, and `/rewind` act on the lead's conversation, so Claude Code asks for confirmation before running them from this view. `/model` and `/fast` set the lead's model and fast mode, so they don't run from this view at all. This describes agent teams, an experimental feature enabled by `CLAUDE_CODE_EXPERIMENTAL_AGENT_TEAMS=1`.